A video creator drafts her scripts in Claude and would like to produce the visuals in that same conversation, without switching to another app.

Magnific, the AI creative platform, exposed its tools as an MCP server, which means anyone working in Claude can create Magnific assets without opening the Magnific app. Creators are connecting the Magnific MCP on their own, and some produce complete videos without leaving Claude.

Francisco Castro, VP of Engineering at Magnific, described one test of the connection. Claude Opus was asked to build a 3D scene with no text primitives available. According to Castro, "Opus decided on its own to generate ten textured 3D models and upload them through the MCP to compose the scene." That account covers a single test reported by Magnific.